**Claude Code's desktop command on a Windows Arm laptop**

Jonas just received a Windows laptop with an Arm processor. His team's onboarding notes include Claude Code's desktop command, and he is unsure whether that step applies to his hardware or whether he should skip it.

It applies on a recent enough version. Claude Code 2.1.334 (December 1, 2026) added `/desktop` and `claude --desktop` on Windows Arm computers. The first form is a slash command typed inside a Claude Code session, and the second is a flag given on the command line:

```
claude --desktop
```

Jonas can check what he has installed with `claude --version` and needs 2.1.334 or later on this machine. A teammate on Linux needs the following release: Claude Code 2.1.335 (December 3, 2026) added the same command and flag on Linux desktops.